A long agentic task on the Claude API can outgrow the context window before it finishes. One remedy in the beta SDK tool runner has the API write a summary when the conversation hits a configurable token count. Your code doesn't need to resend the summary, since the runner passes it back on subsequent requests. This mode is called compaction at a token threshold.